A training coordinator needs shop-floor crews and lab scientists alike to start using new AI tools and share what works. TAMKO Building Products used a mandate and a recurring event, as CEO David Humphreys told Anthropic. In January 2025, TAMKO's manufacturing VP told people to use AI ten times a day and get used to it. In July 2025 the roofing maker held its first virtual AI Summit, where 16 of its own people presented real use cases and more than 200 employees dialed in. Every summit asks the same three questions: what was the business problem, how did we apply AI, and what was the value? By the interview TAMKO had run five, and the most recent was the first to feature agents doing real work.